`BetaRBACGroup` is the object returned by the Claude API's Get RBAC Group endpoint, a beta organization endpoint for Claude Enterprise organizations only. It represents the RBAC (role-based access control) Group that was requested. The example 200 response has seven fields: `id`, `created_at`, `name`, `role_ids`, `source_type`, `type` and `updated_at`.

```json
{
  "id": "rbac_group_012rppKaSVsmTo6NqRDXQXNF",
  "created_at": "2024-10-30T23:58:27.427722Z",
  "name": "Engineering",
  "role_ids": [
    "rbac_role_016J8xVtKpDq3Wy9ZmN2hR4s"
  ],
  "source_type": "direct",
  "type": "rbac_group",
  "updated_at": "2024-10-30T23:58:27.427722Z"
}
```